An engineering manager is paying for several developer tools and wants to know whether another team has consolidated and seen a measurable gain. Wordsmith, a small, Europe-based company that builds AI-powered legal technology, reports such a change in Anthropic's customer case study. Wordsmith's engineering team adopted Claude Code extensively, dropping many licenses in favor of Claude's development environment. According to the case study, the shift delivered a 20-30% improvement in developer velocity, the pace at which developers complete work, and accelerated feature development across the platform. The case study also headlines the result as "20-30% faster feature development" from using Claude Code across the development team. The manager should treat the range as Wordsmith's reported experience.